**I lead a business unit and work closely with our finance team, but I'm not in finance myself. My impression is that the Abacum plugin for Claude is meant for people like me as well. Have I got that right?**

You have. The Abacum plugin's listing in the Claude marketplace says that it is "Built for FP&A and finance teams and the business leaders they plan with." A business leader who plans with finance is part of the stated audience, alongside the FP&A and finance staff. Abacum is a business planning platform, and the plugin lets Claude answer from the actuals, budgets, forecasts and scenarios held there. Your own Abacum access sets the limit, because Claude can only reach what your Abacum user can see.